**Go 1.25 as the floor for Claude API access in Go**

Before adding Claude API calls to a Go codebase, check which Go release the project builds with. Version 1.25 is the oldest one that meets the requirement, so Go 1.24 and anything earlier fall short of it. This lower bound of Go 1.25+ belongs to the Anthropic SDK for Go, the library in the anthropics/anthropic-sdk-go repository.